Long technical reports sometimes get cut off, leaving a documentation engineer's pipeline with a half-written block and no clear way to tell whether the work can carry on.

The Claude API's beta `resumption` parameter, available in a Message Batch request's `params`, addresses this:

```json
{"resumption": {"type": "enabled"}}
```

With it enabled, a response that stops at `max_tokens`, at the server timeout, at `pause_turn` or at a refusal leaves any incomplete block out of `content`. The pipeline then reads `stop_details.resumption`, which says whether a token continues the turn. After a refusal, that token is for another model, not the one that refused.

The feature has to be switched on. The default is `{"type": "disabled"}`, which returns no token.